Some Sentry organizations refuse a user-bound MCP OAuth token, for example because they enforce SSO, and repeating the sign-in does nothing to change that. A different and fixable fault looks identical: Claude Managed Agents matches credentials to MCP servers by URL, so a credential URL that differs from the one in `agent.yaml` also fails. Comparing the URLs tells the two apart. In the Sentry autofix quickstart, both show up as `validation status invalid` from `sentry-login` or as `mcp_authentication_failed_error` on the first fix.